**I've used a few app builders and I care about file access. Which tools does the Macaly Cloud plugin give Claude for working with files?**

Seven of the 20 tools in the Macaly Cloud plugin deal with files and media. Six have "file" in the name: `list_files`, `read_file`, `write_file`, `edit_file`, `upload_file` and `delete_file`. The seventh, `list_media`, is the one named for media. Writing and editing appear as two separate tools, `write_file` and `edit_file`. The work happens in Macaly's cloud development environment, which Macaly provides along with the database and production hosting.